To hear about what happens in a Zoom Video SDK session on Linux, a C++ bot subclasses the SDK's delegate interface and overrides its virtual callback methods. The Zoom plugin in anthropics/knowledge-work-plugins demonstrates this in its "Session Join Pattern" guide. The interface being extended is `IZoomVideoSDKDelegate`, and the subclass, found in a header file named `BotDelegate.h`, is called `BotDelegate`.

```cpp
class BotDelegate : public IZoomVideoSDKDelegate {
    // overridden callbacks, for example:
    virtual void onSessionLeave() override;
};
```